A program manager at a housing nonprofit had Claude build a small interactive budget tool in a chat and wanted a partner agency to try it. Her admin, meanwhile, wanted to understand what outsiders could ever see.

On Claude Team and Enterprise plans, people outside the organization can see only artifacts, meaning things Claude built in a chat such as an interactive page or tool, and only if the organization's settings allow it. Owners control two kinds of outside sharing: by email invitation and by link. The defaults for email invitations differ by plan. They are on by default on Team and off by default on Enterprise. If this nonprofit is on Enterprise with default settings, the program manager needs an Owner to turn on email invitations before she can invite the partner by email. On Team, an Owner who wants to stop such invitations has to turn them off.